A radio station's show-notes tool has a Go service and a Ruby service, and both retry declined Claude requests on a backup model. The lead engineer wants to control which beta names each service adds to its traffic.

Only the Ruby side has that control. The client-side refusal fallback middleware (beta) adds `fallback-credit-2026-07-01` to every request that it handles. In Go and PHP this always happens. In Ruby, Python, TypeScript, C# and Java it is the default value of the `betas` option, which can be changed.

An empty `betas` list sends no betas, and refusals then come without a credit token, the token that the middleware sends along with a retry. That affects streaming: in Ruby, TypeScript, C# and Java, a streamed refusal with no token is returned to the caller instead of being retried.